A QA engineer, Diego, is worried about one flaky payment test that keeps slipping out of view. He has a sticky note reminding him to raise it every week. He also spotted that this week's team summary names the wrong owner for a ticket.

Both needs are met by replying in the thread. The summary is a digest posted by a Claude Tag routine, which is work Claude repeats on a schedule in the team's channel. Anyone in the channel can reply under the digest post, either to correct it or to ask Claude to watch one item, and Claude includes that in the next digest. Diego writes under the post, "The checkout ticket belongs to Mei, and please watch the payment test." He does not need to be the person who set up the routine.